**Q: Any way to gate web searches behind a sign-off? Claude Managed Agents.**

Yes, through permission policies. In Claude Managed Agents, a permission policy can require approval before an agent searches with `web_search` or fetches a page with `web_fetch`. This is useful on a self-hosted server because of where the data goes: queries and URLs can carry session text to the inference provider's search service and to the sites an agent reads. Domain settings such as `web_tools.allowed_domains` don't limit search queries, so an approval requirement gives you a checkpoint ahead of a search or fetch that domain lists don't provide for queries.